A developer who sets effort to Max in one Claude Desktop Code session and then opens another session will find that the new one does not begin at Max. To use Max there, the developer selects it again. This follows from v2.16120.0, dated 2026-09-29, which limited the Max effort level to the current session and so brought the Code tab in line with the Claude Code CLI.